**Thinking is disabled on my latest Claude API requests, yet input tokens didn't shrink like I expected. Where's the extra coming from?**

Look at the history you're sending. With thinking off, thinking blocks from earlier turns can still stay in the context and be billed as input. Switching the setting doesn't guarantee that blocks already in the conversation go away. A kept block counts at the length of the full thinking even when its `thinking` text is empty, so it's easy to overlook.

To change which earlier blocks stay, use thinking block clearing. Also note that changing `thinking.type` between requests misses the prompt cache for messages and, depending on the model, can miss it for tools and system prompt.